**Tool-use and tool-result events tracked in a Managed Agents client (Python)**

`agent.custom_tool_use`, `agent.tool_use` and `agent.mcp_tool_use` are the three events from which the Claude Managed Agents reference custom tool loop (Python 3.11+, `anthropic` 2.19.0+, beta sessions API) registers a tool call, stored under the event's ID. Each kind of call is later marked closed by a result event, and every result type names its call with a different ID field.

```python
match event.type:
    case "agent.custom_tool_use" | "agent.tool_use" | "agent.mcp_tool_use":
        calls[event.id] = event
    case "user.custom_tool_result":
        states[event.custom_tool_use_id] = "closed"
    case "agent.tool_result":
        states[event.tool_use_id] = "closed"
    case "agent.mcp_tool_result":
        states[event.mcp_tool_use_id] = "closed"
```